**Which iOS build of the Zoom Video SDK does the Zoom plugin's version reference describe?**

It describes version 2.5.0. The iOS versioning and compatibility reference in the video-sdk skill of the Zoom plugin, a partner-built Claude plugin in the anthropics/knowledge-work-plugins repository, records the SDK package as `zoom-video-sdk-iOS-2.5.0.zip`. The internal version file of that package reads `v2.5.0(33006)`. Both values appear under the heading "Package evidence". The zip file name carries only the version 2.5.0, while the internal version file adds `33006` in parentheses, so the full string `v2.5.0(33006)` is the more specific of the two identifiers for the Zoom Video SDK iOS package.